**Effort and task budgets both sound like "how hard Claude works." Do I have to pick one?**

They are complementary, and a Claude Messages API request can carry both. The effort parameter tunes depth: how deeply Claude reasons about each step. A task budget, which is in beta and needs the `task-budgets-2026-03-13` header, tunes breadth: how much total work Claude does across the agentic loop. Both sit in `output_config`, as in this Python setting for a supported model such as Claude Opus 5.6:

```python
output_config = {
    "effort": "high",
    "task_budget": {"type": "tokens", "total": 64000},
}
```

Change `effort` when you care about the thoroughness of individual steps. Change `task_budget` when you care about the overall amount of work in the loop.